**Q: My habit is to write the whole draft and add references afterwards. Does the asset-comps guide object to that, and what else does it count as a citation error?**

It does object. The asset-comps writing style guide in anthropics/life-sciences lists backfilling citations after writing as a mistake, and says to add citations immediately when information is extracted from a source. Its other listed mistakes are writing "Studies show..." without citing the studies, stating "Drug X is in Phase 3" without a link to the trial registry, stating an approval year without linking the FDA announcement or label, and citing Wikipedia, discussion boards or unreliable sources. One form it recommends instead:

```markdown
[Drug X's Phase 3 trial (NCT#####)](url) enrolled 200 patients
```